**Hi! I look after the plugins for our organization, and I'd love to pull up how a particular one has been shared without clicking around. Can the TypeScript SDK give me that?**

It can. The Anthropic TypeScript SDK puts a `shares` sub-resource under organization plugins in its beta namespace, and its `list` method returns the shares of one plugin:

```ts
client.beta.organization.plugins.shares.list(pluginID, { ...params })
// -> BetaPluginSharesPageCursor
```

Pass the ID of the plugin as the first argument and the params object second. The SDK sends GET /v1/organizations/plugins/{plugin_id}/shares, and the result is a `BetaPluginSharesPageCursor`. Because the call is scoped to a single plugin, you need that plugin's ID before you make it.